**One service creates our compaction summaries and a different one sends the chat turns. Which of them needs the beta header?**

Both do. On-demand compaction on the Claude API is in beta, and `compact-2026-09-04` is required on the request that asks for the summary and on every later request that carries the signed `compaction` block.

The two omissions fail differently:

- **Summary request without the header:** a 400 whose message says the `compaction` parameter `requires anthropic-beta: compact-2026-09-04`.
- **Later turn without the header:** a 400 validation error saying `compaction` is not one of the expected content block types. This message never mentions the header, which makes it easy to misdiagnose.

In the Python SDK, pass `betas=["compact-2026-09-04"]` to `client.beta.messages.create` in both services.